**Legacy ZDR workspaces and the first EFS bucket**

An existing workspace on **Legacy ZDR** (Legacy Zero Data Retention) gets different treatment when it receives its first bucket as Enterprise Frontier Safeguards (EFS, beta) is turned on in the Claude Console. Ordinarily, Sealed Safety Data, meaning encrypted prompts, responses and model reasoning, might go to Anthropic-managed storage until the bucket selection takes effect. For this kind of Claude Platform workspace, Anthropic retains no more of its data during that period than on Legacy ZDR.